**Coordinates in computer toolset calls**

Coordinates that Claude sends through the computer toolset (`computer_toolset_20260801`), the Claude API's current shape for computer use, are pixel positions on the full screenshots your application returns. A `zoom` call does not change that frame of reference for later actions. Your application is also responsible for size: each screenshot must already fit the model's image limits when you return it.